**closing-checklist (Corporate Legal plugin)**

closing-checklist belongs to Corporate Legal, a plugin in the Claude marketplace, and it answers the question of what is blocking a deal's close. The plugin's listing says that it maintains the closing checklist with status, critical path and days to close. The listing also calls it self-updating: it ingests new items from diligence findings and schedule builds, and it tracks their status.